A job can be worth quoting even though part of the request conflicts with the plant's capabilities. No extra, in-between recommendation exists for that case. The answer remains `bid`, the reasoning goes with it, and the violated constraints are reported separately on their own list. Only two recommendation values are used, `bid` and `no_bid`. This rule belongs to the bid/no-bid reference of `customer-inquiry-intake`, a skill in the Claude for Manufacturing plugin.